**I'm new to the Small Business plugin. After Claude builds a custom skill for me, what else will it suggest, and is it going to keep pitching things I've said no to?**

The build-agent skill in Anthropic's Small Business plugin names a few follow-ups once a build is done. One is `build-connector`, for when the new skill hit a tool that isn't connected. The others are "brief me", which folds the new skill's output into the daily picture, and "Monday brief", if the skill should feed the weekly one. Claude is told to offer at most three follow-ups and to skip any offer that you already declined in that session, so a suggestion you turned down earlier in the session shouldn't come back.